A technical lead at a logistics firm, Tomasz, is comparing automation tools. Some of his processes must run the same fixed steps every time, while others would suit an AI agent that decides what to do next. He wants to know whether one platform claims to cover both kinds.

Celigo makes that claim for integrator.io, the product behind its connector in the Claude marketplace. In Celigo's words, integrator.io is "an intelligent automation platform built for limitless scale and mission critical use cases, from deterministic to fully agentic." Deterministic describes the fixed-step work, and fully agentic describes work handled by an agent. The description is Celigo's own. If it fits his needs, Tomasz can add the connector to Claude through the "Add to Claude" link on the Celigo listing.